**Isn't `client.messages.stream()` just shorthand for `create` with `stream: true` in the Anthropic TypeScript SDK? I've been treating them as identical.**

Both stream a Claude API response, but they differ in what they give you and in memory use. Calling `client.messages.create({ ..., stream: true })` returns an async iterable of the stream's events and nothing more. Since it never assembles a final message object, it uses less memory.

The helper `client.messages.stream(...)` does more work: it adds event handlers such as `.on("text", ...)` and accumulates the response, so that `await stream.finalMessage()` can return the complete message.

Pick `create` with `stream: true` when you only need the events and want the smaller memory footprint. Pick `client.messages.stream(...)` when you want the Anthropic TypeScript SDK to build the finished message for you.